While planning a museum's exhibit-text generator, Tomás drafted a small message queue so that the curator agent could learn which writers exist and send them assignments. He had also pasted the helper names into a lookup function.

Neither piece is needed with Claude Managed Agents (beta). An agent saved with a `multiagent` block and a roster in `subagents.predefined_agents` acts as a coordinator, and its thread (its own event stream and conversation history within the session) receives two delegation tools automatically. `list_agents` shows the roster. `send_to_agent` gives a member a task or sends it a message.

The coordinator decides when to use them, so Tomás's client creates one session and reads one stream. His effort goes into each helper's `name` and `description`, which the coordinator reads when choosing whom to spawn. Helpers see none of the coordinator's conversation, so every task has to carry its paths, constraints and report format.